`bash_20250124` is the current version of the Claude bash tool, a client tool through which Claude asks an application to run shell commands. The bash tool is offered on every model through the Messages API. Its applicable endpoint is `/v1/messages`, with the `bash` tool listed in the request. This call with the Python SDK includes it:

```python
client = anthropic.Anthropic()

response = client.messages.create(
    model="claude-opus-5-6",
    max_tokens=1024,
    tools=[{"type": "bash_20250124", "name": "bash"}],
    messages=[
        {"role": "user", "content": "List all Python files in the current directory."}
    ],
)
```